Before changing her search pipeline, graduate student Anika wants a saved record of the starting scores. Until now she has copied them into a notes file that no tool can read.

The Claude Cookbook guide on retrieval augmented generation (RAG), published July 2, 2024, stores its baseline summary as JSON in Python:

```python
with open("evaluation/json_results/evaluation_results_one.json", "w") as f:
    json.dump(
        {
            "name": "Basic RAG",
            "average_precision": avg_precision,
            "average_recall": avg_recall,
            "average_f1": f1,
            "average_mrr": avg_mrr,
            "end_to_end_accuracy": e2e_accuracy,
        },
        f,
        indent=2,
    )
```

The location and keys matter. The guide's charting helper, `plot_performance`, reads JSON files from `evaluation/json_results` by default, skips any file without a `name` field, and needs all five metric keys. Anika can save each later experiment in the same folder under a different file name and `name` value, and the helper will chart them beside "Basic RAG".